Amara belongs to two organizations on claude.ai, one for her employer and one for a side project. She adds a tool server from the terminal, clicks through the browser steps, and presses Enter, but Claude Code reports that it `isn't connected yet`.

She is running `claude mcp add --web`, which adds a remote MCP (Model Context Protocol) server to claude.ai as a connector and waits up to 10 minutes. After `isn't connected yet`, the command continues unless the message starts with `Stopped waiting`. Amara needs to finish on claude.ai with the same account and organization that Claude Code is signed in to. The command prints them when it has them, so she compares them with her browser.

Another message, `Claude Code can't tell yet whether`, also leaves the command running. In that case she presses Enter once she has finished on claude.ai.